The primary owner and the organization owner have different powers when choosing scopes, the permissions that an Enterprise Admin API key holds in Claude Enterprise. The primary owner can select every scope. An organization owner is limited in two ways: only Compliance API scopes are available, and only on a key for the owner's own organization. Any other scope, such as `read:members` or `write:plugins`, means asking the primary owner.